`anthropic.Anthropic()` creates the client in Anthropic's Python inventory agent for the Claude API, and four type annotations describe the data around it. `ToolParam` marks the tool definition. `list[MessageParam]` marks the conversation history. `Message` is the type of the response, and `list[ToolResultBlockParam]` covers the tool results. These abbreviated lines show where each one goes:

```python
client = anthropic.Anthropic()
get_record: ToolParam = {...}
messages: list[MessageParam] = []

def send() -> Message: ...

results: list[ToolResultBlockParam] = [...]
```